The data-context-extractor skill in Anthropic's Data Analyst plugin relies on three of its own files when generating a new skill. `references/skill-template.md` is the template for SKILL.md, `references/sql-dialects.md` supplies the appropriate SQL dialect notes, and `references/domain-template.md` is the template for reference files. Once all files are created, the skill has Claude package them as a zip file and present it to the user with a summary of what was captured.